**I'm new to Zoom Phone and want texts to customers to kick off reminders for my team. I assumed the Zoom plugin for Claude only deals with voice calls. Is texting left out?**

Texting is covered. Among the Zoom Phone scenarios in the partner-built Zoom plugin, which sits in Anthropic's knowledge-work-plugins repository, the third is SMS follow-up automation. It combines two pieces: `zoomphonesms://` and the SMS events from Smart Embed, the Zoom Phone feature the plugin also uses for its CRM sidebar softphone. Together they are used to trigger follow-up tasks and SLA (service-level agreement) timers, which fits the reminder workflow you describe.